For a searchable knowledge base at a civil engineering firm, a developer wants each Claude conversation to land in storage as it happens. He has no wish to block anyone, and he would rather not write a scheduled job that keeps asking for new chats.

Inference hooks, available to Claude Enterprise organizations, can serve as real-time transcript archival. Anthropic sends the conversation transcript by HTTPS `POST` to the organization's AI security server before inference runs. His server archives each transcript as it arrives and always returns the same verdict:

```json
{"action": "allow"}
```

The data is pushed to him, which makes this an alternative to polling the Compliance API, where the organization calls Anthropic's API after the fact. The transcripts include message text, tool calls and their results, but never system prompts or raw file and image bytes.